The phone rings at a nail salon, and a client asks to shift her appointment to later in the week with the same technician. Yuki, at reception, has to see who is free and make the change without guessing. The `salon-bookings` component of Beauty Salon CRM by MakeBox, a Claude plugin, does this work. It shows a salon's day or week by stylist, finds free times, and books, moves or cancels a visit. Those changes happen after approval. Its description says to use it when someone at a hair, nail, lash or barber salon asks things like what is on today or who is free. Yuki asks in the chat for the technician's free times, agrees on one with the client, and approves the move.